`thinking.block_binding.prefix_mismatch_behavior` is a beta setting that controls what the Messages API does with thinking blocks invalidated on Claude Fable 5.2. Blocks become invalid when the system prompt, tools, or an earlier message changes between requests, and the default is to reject the request. Setting the field to `"drop_block"` makes the Messages API discard those blocks instead. The setting uses the beta header `thinking-binding-controls-2026-08-01`.